**`webhook_ttl` on `MCPServer` (MCP Events Extension)**

`webhook_ttl` sets the cap on the time to live (TTL) that a server grants webhook subscriptions, in the non-normative Python SDK guidance of SEP-3415, the Model Context Protocol (MCP) Events Extension (2026-10-05). A TTL suggested by a client is clamped to at most this value. Each webhook subscription is held with its own TTL within the cap. The SDK obtains events by polling the check function or by direct emit, then POSTs them with HMAC signatures to the subscriber's callback URL.

```python
server = MCPServer(
    webhook_ttl=timedelta(minutes=30),
)
```